A product designer has a long history in the Claude account on her work email and wants to keep working from it now that her employer has claimed the domain under Claude Enterprise.

"Bring what you can" is the fitting option, because it takes existing personal-account data into the organization's Enterprise workspace. It requires a seat in the organization, so her first step is asking her admin for one. The option isn't offered where HIPAA readiness or customer-managed encryption keys (CMEK) are turned on.

Some things stay behind in the personal account, most importantly custom skills, Claude Docs, Cowork tasks in the cloud, and connected apps. Before she confirms, Claude shows a list of what will and won't move from her account. She should save whatever won't move first, since the personal account closes after the move and is deleted with what remained.